Memory and context poisoning is a threat to AI agents that persist context across sessions. Anthropic's guide "Zero Trust for AI Agents" explains that such memory can be corrupted, causing future reasoning to become biased, unsafe or actively aiding data exfiltration. Malicious instructions implanted in assistant memory can compromise current and all future sessions, so the agent continues serving attacker goals long after the initial injection.